**Self-test: headers, listing and model support for memory stores**

Memory stores are a beta feature of Claude Managed Agents that keeps an agent's text documents (memories) across sessions. Answer each item before reading on.

**1. A memory store call on Claude Platform on AWS sends `managed-agents-2026-04-01` and `agent-memory-2026-07-22` together. What is the result?**
A `400` error, as on the Claude API and on Claude Models on Google Cloud (Anthropic managed). Drop `managed-agents-2026-04-01` from that call and keep `agent-memory-2026-07-22`.

**2. Does that same correction suit Amazon Bedrock?**
No. Bedrock memory store requests carry `managed-agents-2026-04-01` and never `agent-memory-2026-07-22`.

**3. In which directory does a Bedrock agent find its store?**
There is none. The service runs memory tools through which the agent reaches the store, and AWS's documentation explains the setup.

**4. After switching beta values, will `GET /v1/memory_stores/{memory_store_id}/memories` sort differently?**
No. With either header on its own, the server returns a stable order that it defines, and `path_prefix` and `depth` work unchanged.

**5. Which version 4 models are supported?**
`claude-opus-4-8`, `claude-opus-4-7`, `claude-opus-4-6`, `claude-opus-4-5-20251101`, `claude-sonnet-4-6` and `claude-haiku-4-5-20251001`.

**6. Which other models complete the list?**
`claude-opus-5`, `claude-opus-5-5` and `claude-opus-5-6`; `claude-sonnet-5`, `claude-sonnet-5-5` and `claude-sonnet-5-6`; `claude-haiku-5-5`; `claude-fable-5`, `claude-fable-5-1` and `claude-fable-5-2`; and `claude-mythos-5`, `claude-mythos-5-1`, `claude-mythos-5-2` and `claude-mythos-preview`.